Access can reach many Slack channels while the Claude Tag API (beta, Claude Enterprise organizations only) shows no target for the attachment behind it. Targets are limited to channels and workspaces, so an auditor tracing a named set of access, called a Claude Tag Bundle, needs claude.ai to find anything else it is attached to. One attachment found only that way is a rule that covers many channels, the mechanism for attaching a Bundle to channels by name.